**Q: My Claude Code `spawn-runner` hook sometimes gets an empty session ID. Bug? And can I spot those calls by `CLAUDE_RUNNER_ATTEMPT` being 0?**

It isn't a bug if `--min-idle` is set. In self-hosted environments (public beta, Team and Enterprise plans), that option produces pre-warming requests, which boot a standby runner ahead of any specific session. The standby registers unbound and claims queued work like a fixed-fleet runner.

For these requests, `CLAUDE_RUNNER_SESSION_ID` and `CLAUDE_RUNNER_SESSION_UUID` are empty, `CLAUDE_RUNNER_CLIENT_PLATFORM` is unset, and `CLAUDE_RUNNER_ATTEMPT` is `0`. The attempt value alone won't identify them, because a request for a real session can carry `0` too. It is a per-session counter meant for logging, and it is neither a retry count nor a request count.